**Decision guide: SigV4 or a short-term API key on Claude Platform on AWS**

An application calling Claude Platform on AWS, Anthropic's own service delivered through AWS infrastructure, can authenticate in two ways.

**Use SigV4 when AWS credentials and request signing are practical.** SigV4 is the AWS signature scheme. The SDK client signs calls with the service name `aws-external-anthropic` and sends them to `https://aws-external-anthropic.{region}.api.aws/v1/...`. It locates credentials through the standard AWS chain, in this order:

1. Arguments given explicitly to the constructor.
2. The environment: `AWS_ACCESS_KEY_ID`, `AWS_SECRET_ACCESS_KEY`, `AWS_SESSION_TOKEN`.
3. The shared profile.
4. An assumed role or instance metadata.

A server that already has a role, or a laptop with a shared profile, fits this path.

**Use a short-term API key when signing is impractical.** Browsers and simple scripts are the typical cases. A token-generator package, specific to each language, mints the key, and you hand it to the client as `api_key`.

The cost of the second option is renewal. Three limits bound the key, and whichever is shortest decides when it ends: the duration requested, the expiry of the credential it was minted from, and a ceiling of 12 hours. Asking for a longer duration cannot get past the other two. A one-off script that finishes well inside those limits suits a short-term key, while a process that runs for days would need new keys along the way.